**Q: I'm new to estimating at a job shop. Someone mentioned a Claude skill that handles a request for quote from start to finish. What does it actually do?**

That is `rfq-to-quote`, a skill in the Claude for Manufacturing plugin. It runs the whole chain from RFQ (request for quote) to quote. It reads the inquiry and its drawings, checks them against what the plant can build, drafts questions back to the customer and returns a provisional bid/no-bid. Later it pulls cost history, routings and closed-job actuals, builds an internal estimating model in Fusion where Fusion is connected, and derives machine hours per operation with each hour's basis labelled. Finally it drafts the quote with its cost basis shown.